# Worked example: tracing tool calls through Claude Agent SDK options (TypeScript)

This configuration needs Agent SDK v0.3.301 or later, since it uses the TypeScript-only `permission_policy` field.

```typescript
import { tool, createSdkMcpServer } from "@anthropic-ai/claude-agent-sdk";
import { z } from "zod";

const weatherServer = createSdkMcpServer({
  name: "weather",
  version: "1.0.0",
  tools: [
    tool(
      "get_temperature",
      "Get the current temperature at a location",
      { latitude: z.number(), longitude: z.number() },
      async (args) => ({ content: [{ type: "text", text: `...` }] })
    )
  ]
});

// inside the argument passed to query()
options: {
  mcpServers: {
    weather: {
      ...weatherServer,
      tools: [{ name: "get_temperature", permission_policy: "always_ask" as const }]
    }
  },
  allowedTools: ["mcp__weather__get_temperature"],
  disallowedTools: ["Bash(rm *)"],
  permissionMode: "default",
  canUseTool: async (toolName, input) => {
    return { behavior: "allow", updatedInput: input };
  }
}
```

**Call 1: `get_temperature`.** Because the policy is `always_ask`, the `allowedTools` entry does not approve it. The call reaches `canUseTool`, where `toolName` is `mcp__weather__get_temperature`, and the returned `behavior: "allow"` approves it.

**Call 2: a Bash command matching `rm *`.** `"Bash(rm *)"` is a scoped rule. Bash stays in Claude's context, and calls that match the rule as written are denied.

**Variation A: shorten the entry to `"Bash"`.** A bare built-in name removes the tool from context altogether. Omitting Bash from the `tools` option achieves the same removal, and Python spells the deny option `disallowed_tools`.

**Variation B: switch to `auto` or `plan` permission mode.** The auto mode classifier can now approve some `always_ask` calls instead of the callback. The tool above leaves `destructiveHint` unset, which counts as `false` for `always_ask` calls rather than taking its usual default of `true`. Adding `{ annotations: { destructiveHint: true } }` as the fifth argument of `tool()` keeps the classifier from approving them.